**Image count limits for the Claude API and claude.ai (July 2024)**

The Claude API and the claude.ai interface had different image limits in the Claude 3 era. As recorded in the evaluation of the Claude Cookbook's Retrieval Augmented Generation (RAG) guide, published July 2, 2024, the Claude API allowed up to 20 images per request. The claude.ai interface was limited to 5 images per turn. These figures describe the documentation of that time and are not a statement of current limits.